Among its sanity checks, the comps-analysis skill in the market-researcher plugin of Anthropic's financial-services repository names two patterns to look for across a peer group. The growth-multiple correlation says that higher growth usually means higher valuation multiples. The size-efficiency trade-off says that larger companies often have better margins, which the skill attributes to scale benefits. Both are worded as tendencies, with "usually" and "often", rather than as fixed rules.